**After several Claude sub-agent calls, I have a pile of separate outputs. How do I merge them into one string without losing track of which quarter is which?**

Wrap each output in a labeled XML tag. The Claude Cookbook recipe "Using Haiku as a sub-agent" (March 13, 2024) produces blocks such as `<info quarter="Q4">...</info>` from its Claude Haiku 5.5 results with this Python code:

```python
extracted_info = ""
for info in extracted_info_list:
    extracted_info += (
        '<info quarter="' + info[1].split("/")[-1].split("_")[1] + '">' + info[0] + "</info>\n"
    )
```

Each `info` is a tuple of extracted text and PDF path. The label comes from the file name: for `FY23_Q4_Consolidated_Financial_Statements.pdf`, the second underscore-separated part is `Q4`.